**One scripted task, many users, poor cache reuse**

Nadia maintains a script that forty engineers run on their own machines, each sending Claude Code the same task. Prompt-cache reuse across them is weaker than she hoped, because each person's system prompt contains details specific to that person.

The Claude Code flag `--exclude-dynamic-system-prompt-sections` addresses this. It moves per-user context, such as the auto memory location, out of the system prompt and into the first user message. That improves prompt-cache reuse across different users and machines running the same task. It is meant for scripted, multi-user workloads with `-p`:

```bash
claude -p --exclude-dynamic-system-prompt-sections "query"
```

The flag applies only with the default system prompt. Claude Code ignores it when `--system-prompt` or `--system-prompt-file` is set, so Nadia confirms that her script uses neither of those before adding it.